PHP LSP takes effect automatically after installation, according to its Claude marketplace listing, which says that Claude then gains enhanced PHP intelligence. Users keep working with their PHP files as normal, while Claude draws on the Intelephense language server for better code understanding, accurate suggestions and reliable refactoring assistance. The plugin depends on Intelephense being installed globally:

```
npm install -g intelephense
```